**Seeing a remote app when Claude can't open it**

When an app lives on a remote machine and the Code tab in Claude Desktop offers no **Dev servers** menu, the way to view it is to launch its server on that machine and forward its port to your own computer. This situation is normal for an SSH session. Claude has no access to the Browser pane's tools in such a session, so automatic verification of changes and opening the app in the pane are both out, and preview servers configured for the project can't be used either.